**When an artifact outlives its chat during disk cleanup**

An artifact that was also changed by another chat, a task, or a Code session remains when its chat is cleared to free disk space in Claude Desktop on third-party (3P) 20.3155.0 or later. The result matches deleting the chat by hand. Being in use is not enough to save a chat's other artifacts: from version 20.10192.0, they are deleted with the chat, unlike under automatic deletion of idle sessions. Both rules describe the **Storage** window, whose deletions users can't undo.